A `max_tokens` limit cut Claude off in the middle of a tool call inside an event ticketing back office, so the developer dropped that response from the history. Moments later, a background seat-map import finished, and its result needed a place to go.

With async tool calls on the Claude API, leaving a response out of `messages` (because it was truncated like this, or empty) means the `user` message sent last is still at the end. The new result belongs in that same message. A message can contain only one result for each call, so the code first looks for the import's `tool_use_id`. If the message has nothing for that call, the result is added, whether it is running or final.

All other blocks stay untouched. That includes a wait call's answer, which remains even beside the new result because it says how that wait ended.